An endpoint that fails on an occasional Claude Managed Agents webhook event but answers `204` to others in between stays enabled, because any `2xx` restarts the failure window. The risk is an unbroken stretch of time with no success at all. Anthropic measures how long that stretch lasts, not how many deliveries fell inside it. Once it has gone on for a sustained period, the endpoint is switched off and its `disabled_reason` reads `auto-disabled after sustained delivery failures`.